**My stream died partway through a strict tool call on a message thread. I have most of the arguments, so can I run the tool anyway and keep going?**

No on both counts. With message threads, a Claude API beta that keeps the conversation server-side, a dropped stream involving a strict tool or a JSON output format is handled like output that failed your schema. Leave the response's tool calls unexecuted and don't continue the thread, even if the API stored the response.

Schema mismatches are rare. On models later than Claude 5.5, such a response can stop with `schema_enforcement_failed`, or it can end in an `error` event when the stream has already sent part of a strict tool call. In each of these situations, create a new thread that omits the response.